**Where a demand letter's record stays without a matter**

A demand letter that is not turned into a tracked matter still has a record, kept solely under `~/.claude/plugins/config/claude-for-legal/litigation-legal/demand-letters/`. Its progress is shown by the status on the demand intake, which Claude is told to set to `status: drafted` first and to `sent` only after the user confirms. This path applies when the user turns down the offer to create a matter, an offer made by the `/demand-draft` skill in the litigation-legal plugin of Anthropic's claude-for-legal repository after the letter is drafted.